A document-review tool that passes scanned PDFs and screenshots to the Claude API at their original size, then returns long written answers, raises three questions for anyone estimating its cost from code. Do the images, PDFs or other large files go into the context at full size? What length do the visible responses reach? Which value does the code give `max_tokens`? The first question is the media check of a code-based cost profile, and the other two together are its output check.